A support engineer at a travel startup has a spreadsheet with several kinds of identifiers pasted into it: organization IDs, workspace IDs and others. He needs to look up one record of flagged messages in the Claude API and isn't sure which value belongs in the URL.

The beta Get Review Case endpoint reads one compliance review case, meaning a record of messages that Anthropic flagged and sent to the organization to review. It takes the path parameter `case_id`, a string holding the ID of the case. Case IDs have the form `rvc_...`, so the value that starts with `rvc_` is the one to use. It goes at the end of the path:

```
GET /v1/compliance/review/cases/{case_id}
```

He makes the call with an Admin API key that has the `read:compliance_review_cases` scope, and the Claude API returns the matching `BetaComplianceReviewCase` object.